**I learn best from examples. What would I actually type to Claude once I have the incident.io plugin?**

The incident.io plugin's marketplace listing names four uses and gives a prompt for each.

- Responding to an incident: "We're seeing elevated 500s on checkout. Open an incident, page the on-call, and start a timeline."
- Investigating what happened: "Summarize incident INC-142: what was the impact window, what did we change, and what's still open?"
- Checking on-call and escalations: "Who's on call for payments this week, and what's the escalation path if they don't respond?"
- Authoring response documentation: "Draft a runbook for database failover based on how we handled the last two incidents."

The last prompt builds a runbook from how past incidents were handled.